**Finishing a plugin pilot without leaving the pilot group behind**

After a trial, you mark an organization-owned Claude Enterprise plugin `required` (installed, not removable) for the whole organization, yet the Pilot group's members still see it as `available` (installable on request). They keep that value because what their group holds takes the place of the organization-wide value instead of adding to it. A full rollout through the Plugins API has two steps in order: apply the organization-wide value, and afterward delete the leftover override. That override is the group's installation setting.